**We use Microsoft Entra ID. A senior engineer is definitely in the right group and her `attributionProject` is spelled correctly, yet her spend events say `billing_group_ignored: true`. Is the gateway broken?**

Count her group memberships before suspecting the gateway. Microsoft Entra ID omits groups for a developer who belongs to more than 200 of them. The Claude apps gateway sets `billing_group_ignored: true` on a `spend.metered` event when the identity provider didn't send the group the request named, so someone over that threshold can trigger the flag with a correct Claude Code setting. Fix it on the Entra side by configuring it to send fewer groups, and make sure the reduced set keeps the groups that your settings name. The `groups` array from the admin API's `/effective` endpoint shows what the gateway last saw for her.